`.claude/hooks/track-read.sh` and `verify-gate.sh` are a pair of example Claude Code hooks in Anthropic's GitHub repository anthropics/cwc-long-running-agents. Together they implement one primitive for long-running agents: marking a test as passing is denied until evidence has been Read. Evidence here means something like a screenshot or a console log that the agent has opened.